**How many places do I have to visit to set up Claude Tag, and can I stop halfway?**

Nearly all of it runs on one claude.ai page: Organization settings › Products › Claude Tag, at claude.ai/admin-settings. The exceptions are two moments in Slack, namely installing the Claude app and sending the connect message, plus installing the Claude GitHub App if you choose to connect GitHub. You can leave partway, with one catch. The pairing between your Claude organization and the Slack workspace is saved when you leave the page, but the choices you made on the Launch step are not. Setup needs a Team or Enterprise plan, and pairing is Owner-only.